Testers of a patient intake form report that they could not tell when the support person had actually arrived on their page, or when that person was gone. The product owner wants a visible signal at both moments and a record of them. The quick start in the Zoom plugin's Form Completion Assistant guide, in Anthropic's knowledge-work-plugins repository, handles this with two Zoom Cobrowse SDK session events. On `agent_joined` it shows a banner saying the agent is now helping and tracks the start of assistance. On `agent_left` it shows a banner saying the agent has left and tracks the end.

```javascript
session.on("agent_joined", () => {
  showBanner("Support agent is now helping you");
  trackEvent("form_assistance_started");
});

session.on("agent_left", () => {
  showBanner("Support agent has left");
  trackEvent("form_assistance_ended");
});
```

Both handlers are registered on the `session` returned when the SDK initializes successfully.